**`claude_args`**

`claude_args` is an input of the Claude Code GitHub Action (`anthropics/claude-code-action@v1`): a string of CLI arguments passed straight through to Claude Code.

```yaml
claude_args: "--max-turns 5 --model claude-sonnet-5"
```

Three settings matter most. `--max-turns 5` puts a hard cap on the agent loop so it can't run forever. The permission mode of an unattended job should not stop and ask, because no one is there to answer. Allowed tools should cover exactly what the job needs and nothing more, which for a report means read-only.